Priya runs platform engineering at a logistics company. Each time her team sets up a new workspace in its Anthropic organization, someone has to attach the non-human accounts that the build pipelines use and then check which ones are attached. She wants her Rust provisioning tool to handle both steps.

The Anthropic Rust SDK (anthropic-sdk-rust) manages service accounts within a workspace through `client.organization().workspaces().service_accounts()`. Both of her steps use the path `/v1/organizations/workspaces/{workspace_id}/service_accounts`. The `add` method takes `ServiceAccountAddParams`, sends `POST`, and returns a `ServiceAccountWorkspaceMember` when awaited. The `list` method takes `ServiceAccountListParams`, sends `GET`, and returns `Page<ServiceAccountWorkspaceMember>`.

```rust
// add_params: ServiceAccountAddParams -> ServiceAccountWorkspaceMember
client.organization().workspaces().service_accounts().add(add_params).await

// list_params: ServiceAccountListParams -> Page<ServiceAccountWorkspaceMember>
client.organization().workspaces().service_accounts().list(list_params).await
```